Contract-Factory — Sociétés & SIREN, the Claude marketplace plugin for official French company data from the National Business Register (RNE), offers five tools. Its listing names them as follows:

- `check_name_availability`
- `get_company`
- `get_dirigeant_companies`
- `get_etablissements`
- `search_company`

Two of the identifiers include French words, "dirigeant" (a company director or manager) and "etablissements" (establishments).